A row 11 placeholder in the Compliance API's daily Security posture check stands in for an attestation as Failed (`control_failed`) that your store lacks; the endpoint's entry has `status` `failed` and a `null` `current_value`. Except on your first run for the organization, you re-read the Activity Feed and wait 15 days before storing it. The wait counts from the first run that shows that `status`. Row 10, where the response carries an attestation with no matching stored activity, differs: its 15 days count from `attested_at`.